# How to Scaffold a TypeScript MCP Client

The Model Context Protocol (MCP) "Build an MCP client" tutorial (2026-07-28 docs) produces an LLM-powered chatbot client that connects to MCP servers. Its TypeScript version runs on macOS, Windows or Linux and needs Node.js 24 or higher, the latest `npm`, and the TypeScript MCP SDK 2.0.0 or higher.

**1. Create the project and install packages.**

```bash
mkdir mcp-client-typescript
cd mcp-client-typescript
npm init -y
npm install @anthropic-ai/sdk @modelcontextprotocol/client dotenv
npm install -D @types/node typescript
touch index.ts
```

In Windows PowerShell, use `md mcp-client-typescript` for the directory and `new-item index.ts` for the file.

**2. Edit `package.json`.** Set the module type and add a build script. The script compiles with `tsc` and then makes `build/index.js` executable.

```json
{
  "type": "module",
  "scripts": {
    "build": "tsc && node -e \"require('fs').chmodSync('build/index.js', '755')\""
  }
}
```

**3. Add `tsconfig.json` in the project root.**

```json
{
  "compilerOptions": {
    "target": "ES2022",
    "module": "Node16",
    "moduleResolution": "Node16",
    "types": ["node"],
    "outDir": "./build",
    "rootDir": "./",
    "strict": true,
    "esModuleInterop": true,
    "skipLibCheck": true,
    "forceConsistentCasingInFileNames": true
  },
  "include": ["index.ts"],
  "exclude": ["node_modules"]
}
```

**4. Store the API key.** Get an Anthropic API key from the Claude Console, write it to a `.env` file, and list that file in `.gitignore`.

```bash
echo "ANTHROPIC_API_KEY=your-api-key-goes-here" > .env
echo ".env" >> .gitignore
```

Replace the placeholder with the real key, and keep `ANTHROPIC_API_KEY` secure. The client code itself goes in `index.ts`.